**Worked example: counting preserved-thinking breaks**

A team runs an assistant on Claude Fable 5.1 through the Claude API. That model has preserved thinking, so each `thinking` block remains valid only if the conversation before it comes back unchanged. The team wants one number that describes how much reasoning its harness loses.

Suppose the test set has ten conversations of twenty requests each. In one of them, the harness edits an early turn at request 5 and goes on replaying the thinking blocks that came after that turn. The edit invalidates every one of those blocks, and the stale blocks fail again on requests 6 through 20.

Counted by request, that is 16 failures. Counted by conversation, it is one broken conversation, with the break at request 5. The first figure inflates the damage by tallying the same stale blocks repeatedly. The second asks two questions, whether the conversation broke and at which turn, and it is the one that shows whether a fix worked.

The Claude API skill's `/claude-api preserved-thinking-migration` workflow uses this unit. It is built for a harness that already exists. The team first sets scope, a quality bar and a baseline. The workflow then scans for the edits this harness makes, proves them with the API's own response, fixes them one at a time, and measures again. It finishes with two deliverables, the break profile and the changes.

Because this team has an eval, the fixing stage can run as a hill-climb with the drop count as its metric. Each round makes one change, measures it, and keeps or reverts it. The skill's `hillclimb` subcommand supplies that loop.